During a deploy yesterday afternoon, Sofia's MCP server for a shipping product returned errors for a while. She fixed the bug within the hour, yet Claude still sends no label PDFs to her connector's tool and shows no error.

One cause of this symptom lies in the server's recent history. If a server responded to the MCP `server/discover` request in the last day with an error that stops file transfers, no file moves and Claude reports nothing. The remedy is to wait a day and start a new session.

Other causes look the same, so Sofia also checks the file transfer requirements and her Claude Code test setup, such as print mode (`claude -p`) or being signed in to another organization. File transfers use the experimental extension `io.modelcontextprotocol/files`, which may have breaking changes.